**No reply to a mention in a channel with guests**

When `@Claude` goes unanswered in a Slack channel, check whether any members are guest accounts. Their presence keeps Claude Tag off unless someone has enabled it, because off is the default for those channels. Enabling it takes an Owner or a Claude Tag admin, who can do so for all of Slack, for one workspace, or just for that channel through the guest access setting.